"Every new tool means another log format," complains a detection engineer at a hotel chain. She is about to write a script that renames the fields in Claude's login and admin records so her searches can match them against everything else.

Vega does that conversion. It ingests an organization's activity feed from the Claude Compliance API and normalizes it to a common security schema. For Claude Enterprise, the activity feed is the stream of events covering user logins, admin actions, and configuration changes. Once the events share one schema, her team can search, detect, alert on, and investigate Claude audit events alongside the rest of its security telemetry.

In a Claude Enterprise organization, only the Primary Owner can enable the Compliance API, from Organization settings > API. She then needs an access key, created with "+Create key" under Keys, to connect the instance to Vega.